**Where's the unarchive button? We archived a Claude Enterprise MCP tunnel, changed our minds, and its tunnel client logs `invalid credential`.**

No such button exists, because archiving an MCP tunnel is permanent. Removing a tunnel archives it too. To get going again, create a new tunnel with the Helm setup or the Docker Compose setup, whichever you deploy with.

Confirm first that archiving is the cause, since `invalid credential` has several. One of them takes a different path entirely: when your plan or compliance configuration rules out tunnels, the fix is to contact your Anthropic account team instead of creating a tunnel. The remaining causes are another tunnel's connect token, a mismatched tunnel ID, and a research preview tunnel for chart 2 or earlier.